# Troubleshooting: new prompts and refusals after updating to Claude Code 2.1.290

These entries cover behavior that changed in the release of October 5, 2026.

**Symptom: Claude asks before it runs `pyright` or `ps`.**
This is intended. The Bash tool began requesting permission for `pyright` because the command lost its read-only status. More forms of `ps` also started to need approval, where they had run without asking.

**Symptom: a skill or custom command refuses its `!` shell command.**
The command contains raw control characters. Version 2.1.290 began rejecting any of them other than tab and newline. Read the message, which shows their positions, and remove them.

**Symptom: `gh api` in a cloud session rejects a host.**
The built-in `gh api` in cloud sessions began refusing a host other than github.com when that host is set in `GH_HOST` or `GH_REPO`. Name the host with `--hostname` or pass a full URL:

```bash
gh api --hostname git.example.com <endpoint>
```

A note on stderr about a request to another host is expected.

**Symptom: WebSearch limits behave differently in an interactive session.**
The budget used to end after 200 calls. It changed to refill over time, at 100 calls per hour. `CLAUDE_CODE_WEB_SEARCH_REFILLS_PER_HOUR` sets a different rate, and a value of 0 turns it off, so check whether that variable is set in your environment.